The owner of a small shop is quoting a 4140 steel part he has never run. All he has is the plan for a similar part and his own judgement, and he wants to know how such hours will appear.

They land on rung 4, first principles, the lowest level of the hours ladder in the `quote-build` skill of Anthropic's Claude for Manufacturing plugin. Rung 4 covers everything the three higher rungs do not: library feeds, a similar part's routing, the estimator's judgement, or a feature path with no cutting data.

A rung 4 figure always names what would firm it up, for example "a current routing, or plant SFM for 4140 with a 0.5 in carbide end mill", where SFM is the cutting speed. It is never presented as anything firmer than it is.